Claude Cowork, as offered in Claude for Government Desktop, works directly with files on the desktop. Anthropic, which announced its public beta there on July 7, 2026, says this allows agency staff to delegate several kinds of work to Claude: memo creation, RFP (request for proposals) reviews, casework and decks.